A new Model Context Protocol (MCP) extension can get started when any Maintainer creates a repository with the `experimental-ext-` prefix. It can also start inside an existing `ext-<area>` repository if one of that repository's Extension Maintainers, the people listed in its `MAINTAINERS.md`, adds it. Either action places the extension in the Experimental stage defined by SEP-3392, "Extension Lifecycle", created on 2026-09-25. The SEP is Final, so it does not track changes to the protocol made after finalization.